Resumable Messages takes precedence in how a stop is handled. Once a Claude Platform request enables this beta feature with the header `resumption-2026-10-08`, its rules replace the steps that other features' documentation gives for the same stop. The replacement depends on two conditions: the request has Resumable Messages enabled, and the other feature's steps concern that same stop.